"What is the exchange rate today?", "Who leads this company now?" and "Look up the latest news on the launch" have something in common. Each one relies on facts that are current, that may have changed, or that lie outside training data, and the last is also a direct instruction to search. Prompts like these, along with questions about recent events, scores and statistics, lead a supported model such as Claude Sonnet 5.6 to call the Claude API's web search tool when the request provides it.